Sharing a secret manager prefix means sharing reach. In self-hosted Claude Managed Agents, the single identity that the server uses can read every vault credential secret stored under its name prefix, such as `cma-server/prod/`. When one group's credentials have to stay unreachable to another group, don't put both behind the same server. Give each group a distinct identity and a distinct prefix or key vault, which means running a separate deployment per group.